The help desk at a university research lab answers the same question weekly: new programmers trying to log in to Claude don't know whom to ask about access. Oluwaseun, who leads the desk, has been pinning the answer in a chat channel that newcomers haven't joined yet.

Because the lab's developers sign in through the Claude apps gateway, the message can appear where they need it. The optional `login_notice` key in `gateway.yaml`, the gateway's configuration file, sets a notice shown at sign-in:

```yaml
login_notice: This gateway is for Example Corp staff. For access questions, email it-help@example.com.
```

One caution shapes what Oluwaseun writes: anyone who can reach the gateway can read the notice. A contact address suits it, and anything meant only for approved users stays out. The new text takes effect when the gateway next starts.